The word "Null" paired with "false" has stalled a code review at a company that makes meal-kit ordering software. The reviewer wants to know what stops a second write from landing on a file name already used in a customer's bucket, and suspects this line is switched off:

```hcl
Null = { "s3:if-none-match" = "false" }
```

It is active. In the Enterprise Frontier Safeguards (EFS) Terraform setup file for a customer-held Amazon S3 bucket on Claude Platform, this condition means a write must carry the `If-None-Match` header, so S3 refuses it when the name is taken. The write can only create.

The condition sits on transcript writes under `transcripts/*`, on the transcripts setup probe under `transcripts/test-setup/*`, and on `review-summaries/*` and `review-notices/*`. Writes to `review-cases/*` do not have it. The reviewer can check this in the review-only copy; customers run only the file from the **Connect storage** dialog box.